**Enrichley: B2B lead generation inside Claude**

Enrichley is a plugin listed on the Claude marketplace for finding, enriching and validating business-to-business (B2B) leads without leaving Claude. It has four features: People Search, Company Lookalike, Email Finder and Email Validation. Three of them form a sequence that moves from companies, to people, to email addresses, and the fourth can be used independently.

The sequence begins with Company Lookalike. Its input is the website of one customer. According to Enrichley's marketplace listing, the feature analyzes what that business actually does and then finds similar companies and scores them. Enrichley presents this as going beyond broad industry labels and keyword filters.

People Search takes the next step and identifies decision-makers at the companies that were found. Email Finder then finds those people's work email addresses and verifies them. It also works on catch-all domains, meaning domains that accept mail sent to any address, and it charges only for emails that are verified.

Email Validation is for addresses that a user already has, and it can check them on its own.

The order of the steps reflects Enrichley's own recommendation: build a precise company list first. Its stated reason is that enrichment spend and outreach then go toward prospects that fit.